**Q: Box secret script for Claude Desktop: what does it have to output? Is printing the bare secret enough?**

The bare secret is not the expected format. For the Box connector in Claude Desktop on third-party inference, the client secret helper script (the script that hands the Box OAuth client's secret to the app) must print this JSON object, with the secret as its value:

```
{"clientSecret": "…"}
```

Nothing else may appear on stdout, so keep status messages and debugging lines out of it.

The script also has to be installed on every device, since each device supplies the secret for itself. Distribute it through your device management, and place it in a folder that only administrators can change.